**How background sessions outlive a Windows terminal**

To keep its background service alive after the terminal closes, Claude Code on Windows (v2.1.212 or later) launches that service by way of PowerShell: version 7 where installed, Windows PowerShell 5.1 where not. A direct start is the fallback for machines on which neither PowerShell can run. Because of that fallback, a restriction policy aimed only at PowerShell isn't the explanation when starting a background session fails with the error code `EUNKNOWN`.